**Writing a sampling policy for a gateway in front of the Claude API**

A gateway that forwards requests to many Claude models has to decide which of `temperature`, `top_p` and `top_k` to pass through. Apply these rules in order, because every value outside them earns a 400 error.

**Rule 1: check the API version.** On `2026-10-21`, strip all three parameters for every model. On `2023-06-01`, continue, since the accepted values depend on the model and on whether thinking is on.

**Rule 2: Claude 4.7 and later models and Claude Mythos Preview.** Let through `temperature` only when it equals 1 and `top_p` only when it equals 0.99. Drop `top_k`. Don't round `top_p` up: on Claude 4.7 and later models, a value of 1 is rejected, even though the field's description permits 0.99 or more.

**Rule 3: Claude Opus 4.6, Sonnet 4.6, Opus 4.5 and Haiku 4.5.** Look at thinking.

| Parameter | Thinking off | Thinking on |
| --- | --- | --- |
| `temperature` | 0–1 | 1 only |
| `top_p` | 0–1 | 0.95–1 |
| `top_k` | 0 or more | Not accepted |

**Rule 4: never forward both `temperature` and `top_p`.** All the models in rules 2 and 3 reject the pair, and default values don't excuse it. A gateway that fills in defaults for missing fields would break every request this way. `top_k`, when the model takes it, may accompany either parameter.

As a check, `temperature` 0.3 with `top_k` 20 passes on Claude Sonnet 4.6 with thinking off on `2023-06-01`. It fails once thinking is turned on, and it fails on `2026-10-21`.